Useful results from semantic meeting search, meeting asset retrieval or recording-content retrieval over Zoom MCP (Model Context Protocol) take two separate things. One is the required OAuth scopes. The other is a set of account features, and enabling them is a prerequisite that never stands in for the scopes. The `zoom-mcp` skill in the Zoom plugin for Claude identifies these as AI Companion features, with Smart Recording and Meeting Summary as its examples.